**Claude-written text that stays in a redacted export**

Text from Claude can reach an OpenTelemetry collector from Claude Desktop on third-party (3P) through events other than `assistant_response`. Tool inputs are one route: when the `toolDetails` content category is enabled in `otlpContentCapture`, all or part of what Claude wrote for a tool call appears in the `tool_result` event. Prompts are another: a message that Claude sends between Code sessions, for instance, arrives in a `user_prompt` event. Neither is hidden by the Claude Code variable that redacts model responses, `OTEL_LOG_ASSISTANT_RESPONSES`, even when its value is `0`.